The CAISey session link ends every answer from CAISey, CAIS's assistant. It sits under members.caisgroup.com/caisey/ and leads to the full session transcript with citations and data visualizations. Anthropic's Claude for Financial Advisors plugin tells Claude to return the whole address under `sources:`, once per thread, whatever status the read returns:

```
CAISey session: <the address>
```

A read that a skill makes without a dispatch puts the link where that skill says a source link goes. The advisor finds what the thread said there, and the session ID in the link is the only record of the thread the plugin keeps.